Zoho Mail's MCP connector, listed in the Claude marketplace, supports four kinds of action according to its listing: searching, reading, organizing and managing. These actions apply to emails, folders, contacts and related mail activities. The connector, which is also named the Zoho Mail MCP Server, makes this work available to AI assistants that interact with mailbox data using natural language.